**My understanding is that in a Binder Gauntlet run the known binders and non-binders get scored before the new designs do. Have I got that right?**

Yes, that is the order the guide asks for. Those known binders and non-binders are the controls, and the Binder Gauntlet guide in Anthropic's anthropics/life-sciences repository says that in a good run they went through the identical screen first. Their numbers then sit beside the design panel's numbers in the validation dossier. The controls show whether the screen means anything for this target: if it cannot separate the target's known partner from a shuffled sequence, the guide says, the panel's numbers tell you little.